Handing an already uploaded file to Claude looks different in an agent session than in a single request. An agent session can have the file mounted in its sandbox, or can receive a `user.message` event that refers to the file's ID; both belong to Managed Agents. A single request instead carries the `file_id` in an `image`, `document` or `container_upload` block, which is the Messages API form. In both products the file comes from the Files API.